Calling Claude from a C# console app begins with a new project and one dependency. In the Claude API quickstart, `dotnet new console -n ClaudeQuickstart` creates the project and `dotnet run` executes it once the code is written. That code opens with these imports:

```csharp
using Anthropic;
using Anthropic.Models.Messages;
```

Both namespaces come from the Anthropic C# SDK. Its package is named `Anthropic`, and this command, run inside the project directory, installs it:

```bash
dotnet add package Anthropic
```